**Q: Why does what Claude Code writes cost more per token than what it reads?**

A request goes through the GPU in two phases, as Lydia Hallie's August 14, 2026 Claude Code article explains. During prefill, the model reads the input tokens: the system prompt, your `CLAUDE.md`, your message, the files Claude has read and the output of commands it ran. During decode, it writes the output tokens: its thinking, its tool calls and the text you see. Decode happens one token at a time, so a 200-token response is 200 runs of the model, one after the other. Per token, that keeps the GPU busy a lot longer, which is why the article says output is priced at roughly 5x input.